**Q: Every week I copy numbers out of Amplitude and Mixpanel by hand for our team update. Can Claude do that part for me?**

Yes, with Claude in Chrome, the browser extension. You tell it which metrics you want, and it navigates your web analytics dashboards, reads the same reports you would, and pulls out the numbers. Amplitude and Mixpanel are typical examples, but other analytics tools work too. Claude then compiles what it found into a summary that you can paste into a team update or into Slack. You don't export files, switch between tabs or copy figures manually. Log into the analytics tools in Chrome before you start, since Claude reaches the dashboards through your sessions.